**What does the repositories read on a Claude Tag Bundle actually show? I want to know whether the list is complete.**

Get Bundle Repositories in the beta Claude Tag API returns the GitHub repositories to which a Bundle grants Claude write access or read-only access, listed by their current names:

```
GET /v1/organizations/claude_tag/bundles/{bundle_id}/repositories
```

The list can be incomplete, because two kinds of access are not returned. One is access to a personal account's repositories. The other is access that Claude's GitHub App cannot use now. A repository in either group will be missing from the response even when the Bundle holds access to it.